**Worked example: tracing two connection failures through `AIOHTTP_EXC_MAP`**

In the Anthropic SDK for Python (anthropics/anthropic-sdk-python), the file `src/anthropic/_vendor/httpx_aiohttp/transport.py` is copied from version 0.2.0 of the httpx-aiohttp library. It contains `AIOHTTP_EXC_MAP`, whose entries pair an aiohttp exception with the httpx exception that it maps to. Anthropic PBC changed two of those entries. The cases below follow one failure through each entry.

**Case 1: the connection fails without timing out.** Suppose that the aiohttp exception is `aiohttp.ClientConnectionError`. Upstream httpx-aiohttp maps this exception to `httpx.ConnectTimeout`, so the failure would be labeled a timeout although none occurred. The SDK's copy maps it to `httpx.ConnectError` instead.

**Case 2: the connection attempt times out.** Suppose that the aiohttp exception is `aiohttp.ConnectionTimeoutError`. Upstream has no entry for this exception in the map. The SDK's copy has one, and it points to `httpx.ConnectTimeout`. The entry exists so that a connect timeout keeps the exception type that upstream gives it.

**Result.** In the SDK's copy, the first case maps to `httpx.ConnectError` and the second maps to `httpx.ConnectTimeout`. The directory's NOTICE.md states the goal of the two edits in these words: "so that a connection that fails without timing out is not reported as a timeout". One edit changes the target of an existing entry, and the other supplies an entry that upstream does not have.